For a dental-supply ordering site with a single server, the simplest proof of identity is a password-like value. The developer adding login with Claude accounts wants exactly that and reaches for an OAuth library whose default is HTTP Basic authentication.

Signing in with Claude, which is in beta, offers a client secret for confidential clients, the apps that have a back end. In the Claude Console, he opens the app's **Client authentication** tab, clicks **Create client secret**, and follows the prompts. He copies the value immediately, because the Console displays it only once. It stays on the back end and out of source code.

The library default has to change, since HTTP Basic authentication isn't supported. The secret travels in the request body as `client_secret`, taking the place of the `client_assertion_type` and `client_assertion` fields.